Kenji is an Admin for a consultancy's Claude Enterprise organization. A partner asks him to let two practice teams try the new version of projects, but when he opens the relevant settings page he can read everything and change nothing.

The Projects page in organization settings is where the new version of projects is turned on or off and where roles are chosen to use it. Changing it requires Owner access (Manage). Admins, and custom roles that can manage members, see the page as read-only.

Owner access is a beta permission that gives a custom role all of an Owner's admin permissions. It applies only to users whose role is "Custom" and who belong to a group assigned to that role, so Kenji must hand the change to someone with that level of access.